**Branching off without explaining everything again**

After an hour in Claude Code, Yuki has explained her billing service in detail. A side job comes up: writing tests for the refund logic. Her habit is to open a fresh session and paste in a summary, which always drops something important.

A fork removes that step. In Claude Code, a fork is a copy of the conversation so far that takes on separate work, so the hour of discussion comes along with it.

A fork can run in two ways. As a subagent, it does the work and returns its result to Yuki's original conversation. As a separate session, it carries on apart from that conversation. Since Yuki wants the outcome of the test writing reported back where she is working, the subagent form matches her need.